**`status`, `paused_reason` and `schedule.upcoming_runs_at` in the create response**

`status`, `paused_reason` and `schedule.upcoming_runs_at` are included in the response to CreateDeployment, the call that sets up scheduled sessions in Claude Managed Agents (beta header `managed-agents-2026-04-01`). In Python and TypeScript the method is `client.beta.deployments.create`. The first two fields are the deployment's status and its paused reason. The third, nested inside `schedule`, gives the next fire times, meaning when the deployment's upcoming sessions are due.